**`inferenceVertexOAuthClientId` and `inferenceVertexOAuthClientSecret`**

`inferenceVertexOAuthClientId` holds a Desktop-app Google OAuth client ID for Claude Desktop on 3P with Google Cloud's Agent Platform (formerly Vertex AI). Setting it enables Sign in with Google instead of a credentials file. `inferenceVertexOAuthClientSecret` holds the secret of that same Desktop-app client. Because Google does not treat such secrets as confidential, the Admin Console can set the secret. Both are strings, available since Claude Desktop 1.2581.0, and the in-app labels are **Google OAuth client ID** and **Google OAuth client secret**.